**Is message history enough to keep a Skill's working state?**

*I've always relied on resending the conversation. If the Excel Skill generated a sales dataset and I then ask "What was the total revenue?", the history should cover it, right?*

With Agent Skills, the container ID is what carries execution state from one Messages API request to the next. Keep sending the conversation, and also point the second request at the first one's container, repeat the `skills` list, and include the code execution tool again. In Python, with `response1` as the first response and `messages` ending in the new question:

```python
response2 = client.messages.create(
    model="claude-opus-5-6",
    max_tokens=4096,
    container={
        "id": response1.container.id,
        "skills": [{"type": "anthropic", "skill_id": "xlsx", "version": "latest"}],
    },
    messages=messages,
    tools=[{"type": "code_execution_20250825", "name": "code_execution"}],
)
```

The assistant entry in `messages` can be the text blocks of `response1` joined with newlines.